A student followed the steps to disable `Ctrl+J` in the Claude Code VS Code extension: he added `"ctrl+j": null` to the `Chat` entry of `~/.claude/keybindings.json` and ran **Developer: Reload Window**. Pressing the keys still puts a new line in the prompt box, and he has started changing the file at random.

The extension's log can tell him what went wrong. He opens the Command Palette and runs **Claude Code: Show Logs**, then looks for this text:

```
Ctrl+J in the chat input still inserts a newline
```

If the log includes that message, it names the problem, and fixing that named problem is the next step. He should also confirm his version, since unbinding `Ctrl+J` works only on VS Code extension version 2.1.309 or later.